**Q: When tres-rollup-rules calls tres-rollup-review, my understanding is that the candidate rules aren't handed over as arguments at all. Have I got that right?**

Yes. This is Mode A of the tres-rollup-review skill in the TRES Finance plugin for Claude Code, where it serves as a pre-create quality gate for proposed rollup rules. The tres-rollup-rules skill invokes it via the Skill tool, and the review instructions load into the same context that already holds the candidate rule objects. Those objects are already in the conversation, so nothing is passed as an argument.

From there, the skill tells Claude to check the candidates one at a time and produce one verdict line per candidate. Control then returns to tres-rollup-rules Step 2.5.